**Core considerations of the Zoom plugin's distributed meeting fallback architecture**

The distributed meeting fallback architecture, described in a reference file of the partner-built Zoom plugin in anthropics/knowledge-work-plugins, is built on five "Core Architectural Considerations". In the order the file numbers them, they are:

1. Separation of planes
2. Idempotency and dedupe
3. Token isolation
4. Backpressure and queueing
5. Fallback mechanisms

The architecture is meant for high-volume Zoom meeting creation with resilient event processing, and each consideration covers one part of that job.